`filter[]` narrows the results of Get Project Usage, the beta Claude API endpoint `GET /v1/organizations/analytics/projects` for Claude Enterprise organizations with a `read:analytics` key. Each entry has the form `dimension:value`, and the supported dimensions are `project_id`, `rbac_group_id` and `user_id`. Repeated entries for one dimension combine with OR; entries for different dimensions combine with AND. Up to 100 entries are allowed, and any other dimension returns 400.

```
GET /v1/organizations/analytics/projects?filter[]=rbac_group_id:{id}
```